**Q: The Claude Security plugin hunts for bugs in other people's code. Does it have any policy about bugs in itself?**

Yes. The Claude Security plugin for Claude Code, kept at `plugins/claude-security` in the anthropics/claude-plugins-official GitHub repository, has a security policy in its `SECURITY.md` file. The policy starts from the fact that the plugin is a security tool, and says that it is therefore "held to the standard it applies to other people's code." The instruction that follows from this is direct: if you find a vulnerability in the plugin itself, report it. A flaw in the scanner is treated as a security issue in its own right.